Elena inherited a plugin whose procedures are single Markdown files, such as `commands/custom-cmd.md`. She is also starting a fresh plugin for another project, and she wonders whether the inherited one is broken and which style to copy.

The inherited plugin is fine. In a Claude Code plugin, the `commands/` directory holds skills as flat Markdown files, and Claude Code supports both that location and `skills/`. The two differ in shape:

```text
commands/custom-cmd.md
skills/my-skill/SKILL.md
```

A skill in `commands/` is one `.md` file, while a skill in `skills/` has its own subdirectory containing `SKILL.md`. For new plugins, `skills/` is the one to use. Elena leaves the existing `commands/` files where they are, keeps loading that plugin through the Claude Agent SDK, and builds her new plugin with a `skills/` directory from the start.